A customer's IP allowlist, customer-managed encryption keys (CMEK), business associate agreement (BAA), and zero data retention stop covering your app's requests once those requests no longer use the customer's API key. The reason is where they run: under Linked billing, a feature of the Claude Platform OAuth beta, the requests belong to your organization. The data terms and rate limits in force are therefore yours, which is a cost to consider before migrating anyone.